Datadog's agents are built on Claude Managed Agents and use Workload Authorization Grant (WAG) to sign in to Datadog's MCP server and complete tasks for users. WAG is an open standard built on OAuth that lets agents access tools and systems with a traceable identity and scoped access. Anthropic described Datadog's use of it in the December 8, 2026 announcement of WAG support.